**How to run the final verification on an lbo-model workbook**

These steps draw on the post-completion checklist of the lbo-model skill, which belongs to the model-builder plugin in Anthropic's financial-services GitHub repository and fills in Leveraged Buyout (LBO) templates in Excel.

**1. Validate the formulas.** Run the recalculation script. It must return success with zero errors.

```bash
python /mnt/skills/public/xlsx/recalc.py model.xlsx
```

**2. Trace the cash flow statement, if the model has one.** Confirm that its first line is the correct income figure, that non-cash items are added or subtracted as appropriate, and that working capital changes have the correct signs. Then test Ending Cash = Beginning Cash + Net Cash Flow.

**3. Test the supporting schedules.** A roll-forward carries a balance from one period to the next, and each one must satisfy Beginning + Changes = Ending and link correctly to the main statements.

**4. Audit the colors.** Each kind of cell has its own color:

| Cell content | Color | Hex |
|---|---|---|
| Hardcoded input | Blue | 0000FF |
| Calculated formula | Black | 000000 |
| Link on the same tab | Purple | 800080 |
| Link to another tab | Green | 008000 |

**5. Scan alignment and errors.** All numbers should be right-aligned, and no cell may display an error value such as #REF!, #DIV/0!, #VALUE! or #NAME?.

**6. Finish with logical sanity checks.** These close the skill's checklist. Look for a reasonable order of magnitude in the numbers and for trends that make sense. Look also for plainly wrong values, such as a negative where a positive belongs or an impossible percentage, and confirm that key outputs fall within reasonable ranges for the type of analysis.